**Q: Which events tell my client to stop reading a Claude Managed Agents session stream?**

Two conditions end the loop. The first is a `session.status_terminated` event. The second is a `session.status_idle` event whose `stop_reason.type` is anything other than `requires_action`. Written for the TypeScript SDK:

```ts
const stream = await client.beta.sessions.events.stream(session.id)

for await (const event of stream) {
  if (event.type === 'session.status_terminated') break
  if (event.type === 'session.status_idle' && event.stop_reason.type !== 'requires_action') break
}
```

An idle event that does carry `requires_action` is not an exit, so keep reading. If your loop dedupes events after a reconnect, run both checks on already-seen events as well. If the stream throws or ends before either condition is met, reconnect, reading history with `events.list()` before consuming the new stream.